# How to trim an overbuilt agent config in Claude Managed Agents

Consider an agent whose whole task is to reformat one changelog, yet whose config specifies Claude Fable 5.2, dynamic workflows and async tools. When the owner asks to hold its cost down, three settings come up for review.

**Step 1: remove dynamic workflows.** This feature exists for jobs that involve more than one agent or break into many pieces: reviewing hundreds of documents, cross-checking many sources, or applying one step to many items. It appears in the config as

```yaml
multiagent: {type: "multiagent_20261001", workflows: {type: "enabled"}}
```

together with a system prompt line that states which kinds of tasks warrant a workflow run. Every agent taking part in a run spends tokens, which is why a session using the feature needs a budget. For simple jobs, and whenever cost has to stay low, dynamic workflows should be left off. One changelog qualifies on both counts.

**Step 2: return to the default model.** Claude Fable 5.2 (`claude-fable-5-2`) is meant for the hardest long-horizon work. Reformatting a changelog does not fit that description, so the config goes back to `claude-opus-5-6`, the default choice for a Managed Agents agent.

**Step 3: weigh async tools.** These let the agent carry on and answer messages during its tool calls, and they confine a pending approval to the one call that needs it. Having them on is the general recommendation. They can add cost, however, and turning them off is possible, so a cost-conscious owner should know the option exists.

If the job later grows to hundreds of changelogs, and cost is no longer the constraint, step 1 is the one to revisit.